The build pipeline for a translation agency's glossary tool was written to be economical: on each commit, it uploads only the files that changed. After a commit touching one terminology list, Claude's uploaded bundle no longer contains the formatting script or the other lists.

The bundle is a custom Agent Skill on the Claude API, and a new version of one is a complete snapshot, not a delta. Omitted files are not carried over from the previous version. The pipeline should send the full file set every time, which the Python SDK's `files_from_dir` does for a directory:

```python
from anthropic.lib import files_from_dir

client = anthropic.Anthropic()

new_version = client.skills.versions.create(
    skill_id="skill_01AbCdEfGhIjKlMnOpQrStUv",
    files=files_from_dir("glossary_skill"),
)
```

One more rule belongs in the pipeline's checks. `SKILL.md`, the Skill's top-level file with YAML frontmatter, must keep a `name` that matches the Skill's existing name.